Because the law on AI and privilege is changing fast, a lawyer relying on Claude may want to know what to expect from the vendor over time. Published explanations of how the systems work will continue, the commercial terms will track the requirements of professional responsibility guidance, and the company will stay part of the public discussion while the law evolves. Those are the three things Anthropic says it will go on doing, as set out in its guidance on Claude for legal work.